A brewery supply seller tracks stock in an inventory app that Claude's reorder workflow doesn't list. He wonders whether he must switch software to use it.

The restock skill in Anthropic's Small Business plugin calls its named connectors "the tested paths, not a wall." If the owner wants to use a tool that isn't connected or listed, Claude is told to offer another skill, `build-connector`. It checks the connector directory first and otherwise connects through Zapier. It never hand-builds against a raw API.

Once the connection exists, the tool joins the restock skill like any other optional connector, under the same approval gates. For the seller, that means purchase orders and vendor emails still wait for his explicit yes, whichever tool supplies the stock figures.